**How to inspect a failed Claude API call in Go**

A call through the Anthropic Go SDK can fail because the Claude API answered with a non-success status, or for a reason outside the API. The error type shows which one happened.

1. Use `errors.As` to look for `*anthropic.Error`, the type that the SDK returns for a non-success status code. It carries the `StatusCode`, the `*http.Request`, the `*http.Response` and the JSON of the error body.
2. Record `RequestID`. The SDK takes it from the response headers, and it helps when troubleshooting with Anthropic support.
3. Call `DumpRequest(true)` and `DumpResponse(true)` to see the serialized HTTP request and response.
4. If the first check finds nothing, look for other types. When the SDK cannot connect, `errors.As` finds a `*url.Error`, which might have a `*net.OpError` wrapped inside it.

```go
_, err := client.Messages.New(context.TODO(), anthropic.MessageNewParams{
	MaxTokens: 1024,
	Messages: []anthropic.MessageParam{
		anthropic.NewUserMessage(anthropic.NewTextBlock("What is a quaternion?")),
	},
	Model: anthropic.ModelClaudeOpus5_6,
})
if err != nil {
	var apierr *anthropic.Error
	var urlerr *url.Error
	if errors.As(err, &apierr) {
		println("Request ID:", apierr.RequestID)
		println(string(apierr.DumpRequest(true)))
		println(string(apierr.DumpResponse(true)))
	} else if errors.As(err, &urlerr) {
		println("not an API response:", urlerr.Error())
	}
	panic(err.Error())
}
```

The text from `err.Error()` is informative too. For an error status, it includes the status code and the request ID if there is one.

An error may reach this code after more than one attempt. With default settings, the SDK retries certain errors up to twice, which makes three attempts in all. Some create methods are retried in fewer cases.